Step 4, Build Income Statement, is a stage of the Task 2 financial modeling workflow in the initiating-coverage skill of Anthropic's financial-services repository. It tells Claude to create a full P&L (profit and loss statement) with 40-50 line items. Two parts of the statement are linked to earlier work: revenue links to the Revenue Model tab, and cost of revenue links to the breakdown of COGS (cost of goods sold).